`onSmartSummaryEnableRequestReceived`, `onSmartSummaryStartRequestReceived` and `onSmartSummaryEnableActionCallback` are the three approval callbacks in the Smart Summary example for the Zoom Meeting SDK for Windows, from the partner-built Zoom plugin in Anthropic's knowledge-work-plugins repository. Each receives a different handler type and is answered with a different method: `ContinueApprove()`, `Approve()` and `Confirm()` respectively. Every call is guarded by a null check on the handler.

```cpp
void onSmartSummaryEnableRequestReceived(
    IMeetingApproveEnableSmartSummaryHandler* handler) override {
    if (handler) handler->ContinueApprove();
}

void onSmartSummaryStartRequestReceived(
    IMeetingApproveStartSmartSummaryHandler* handler) override {
    if (handler) handler->Approve();
}

void onSmartSummaryEnableActionCallback(
    IMeetingEnableSmartSummaryActionHandler* handler) override {
    if (handler) handler->Confirm();
}
```